The write-spec skill in Anthropic's product-management plugin sets rules for success-metric targets in a feature spec. Targets should be specific, such as "50% adoption within 30 days" rather than "high adoption". They should rest on comparable features, industry benchmarks or explicit hypotheses, and include both a "success" threshold and a "stretch" target. The spec should define the measurement method, meaning what tool, what query and what time window, and state when results will be evaluated: 1 week, 1 month or 1 quarter post-launch.